**Q: First time here. I clicked "Sign in" on Claude Academy and it bounced me to claude.ai. Did I miss the step where I make an Academy username and password?**

There is no such step. Claude Academy lives at its own address, separate from Claude, so it signs you in through a quick one-time authorization: you click "Sign in", approve the request at claude.ai, and get sent back to Academy. Your Academy identity is simply your Claude account, so you have no separate login to manage.

The one prerequisite is having a Claude account. If you don't have one yet, create it at claude.ai first, then return to Academy and sign in.